**We keep the Claude model name in a config file, and it may not match anything predefined in the Java library. My plan is to wrap it with `JsonValue.from(...)` and pass that to `.model(...)`. Fine?**

That plan fails. On a Messages request, the Anthropic Java SDK reads `model` before sending, so a `JsonValue` there makes `create()` and `createStreaming()` throw an `AnthropicInvalidDataException`.

`Model` is an enum-like class, and such classes give you two ways to get a value. Use a constant, such as `Model.CLAUDE_OPUS_5_6`, when one exists. Call `of()` when the value has no constant, which is the route for your configured name. Don't look for a builder or a `toBuilder()` method on `Model`, because enum-like classes have neither.